An operations lead at a property management company is comparing add-ons for a team that handles leases and inspection reports all day. He wants to know what one candidate, the Avanquest PDF API Extension, claims to cover before he spends time trying it.

The plugin's listing in the Claude marketplace gives a one-line summary: "MCP server for the Avanquest PDF API, offering scalable tools for PDF conversion, merging, compression, splitting, and advanced document processing automation." An MCP server is the piece that lets Claude Desktop use those tools. The summary names five areas that he can hold against his team's workload: changing formats, joining files, compressing them, dividing them, and automating document processing. The word "scalable" is the listing's own description of the tools, so he records it as the listing's claim.